Years ago, a solar installer lost an afternoon arguing with a client over who should pay for lifting equipment that nobody had mentioned. He wants his next quote to head off that dispute.

The made-up worked example in the output template of the proposal-builder skill, part of Anthropic's Small Business plugin, illustrates a way. In a quote for five rooftop units, the owner's review lists this under "Open assumptions":

```
- Roof access by existing ladder. If a crane is needed, add USD 1,800.
  This one is stated in the proposal, so it's a change order rather than
  an argument.
```

The assumption is written into the proposal that the customer receives. If a crane proves necessary, the added cost is handled as a change order, an adjustment to the agreed job, instead of an argument with the customer.